**Division of labor between Claude and the host program in a thinking tool agent**

An agent on the Claude API that uses adaptive thinking together with tools is assembled from three parts. The first is a request that carries both `thinking` and `tools`. The second is a loop that executes every tool call and reports the result. The third is a `messages` list in which each assistant response is stored whole, including its thinking blocks. Anthropic's inventory agent, written with the Python SDK and run on `claude-opus-5-6`, shows which side handles what.

Claude's share is to ask for data. It emits a `tool_use` block naming a record ID for the agent's only tool, `get_record`. The lookup happens in the developer's code, which takes the ID from `block.input["id"]`, searches a `RECORDS` dictionary of product and supplier entries, and falls back to the string "Not found" for an ID it doesn't hold.

```python
if response.stop_reason != "tool_use":
    break
results: list[ToolResultBlockParam] = [
    {
        "type": "tool_result",
        "tool_use_id": block.id,
        "content": RECORDS.get(str(block.input["id"]), "Not found"),
    }
    for block in response.content
    if block.type == "tool_use"
]
messages.append({"role": "user", "content": results})
```

Pairing answers with calls also falls to the program. A `tool_result` identifies its call through `tool_use_id`, which repeats the `id` of the `tool_use` block. Whatever number of calls a response contains, their results travel in one `"user"` message.

The program also decides when to stop, and it reads that decision from `response.stop_reason`. The value `"tool_use"` signals pending calls, and anything else ends the loop. The agent records the assistant response in `messages` just before the test shown above, so the closing answer lands in the history like every earlier response.